**Q: What shape is `routes` supposed to have in the Claude Platform MCP tunnel proxy config? Startup dies with `cannot unmarshal !!seq into map[string]string`.**

It has to be a map of names to upstream URLs. The error says the parser found a sequence (`!!seq`, a YAML list) where it needed a string-to-string map, and the proxy exits on that mismatch.

For MCP tunnels on Claude Platform (research preview), the inline form is `routes: { name: http://host:port }`. The block form expresses the same kind of map, with one key per route and no leading dashes:

```yaml
routes:
  mcp: http://your-mcp-server:8080
  auth: http://your-auth-server:8080
```

Rewrite any list entries as `name: URL` pairs and start the proxy again.